`subagentPromptCacheTtl` and `promptCacheTtl` are complementary Claude Code settings: the first covers exactly the requests the second doesn't. `promptCacheTtl` handles the main conversation's prompt cache lifetime, and `subagentPromptCacheTtl` handles the rest. Set both to choose a lifetime for every request Claude Code makes. Each requires v2.1.242 or later. This settings.json keeps the main conversation on one hour and subagents on five minutes:

```json
{
  "promptCacheTtl": "1h",
  "subagentPromptCacheTtl": "5m"
}
```